**Catch-up schedule for organization webhooks**

A catch-up is your own check for events that never reached an organization webhook endpoint (Claude API, beta). Run it at a regular interval, such as once a day, and also at three moments: when you first add event types to an endpoint, after your endpoint has an outage, and after you turn an endpoint back on. It is needed because Anthropic doesn't tell you when it drops an event, disables an endpoint, or skips an event for a disabled endpoint.